A fitness app once had an agent send a weekly digest on a timer through self-hosted Claude Managed Agents. The team archived that job recently. They are now restoring a backup taken on 0.20.0 or later, from before the archiving, and they don't want the digest going out again.

Timed jobs like this are scheduled deployments. After a restore they follow the schedules in the backup, even if someone archived, paused, or edited them later. Pause all of them before the server starts:

```sql
UPDATE deployments SET paused = TRUE, next_run_at = NULL
  WHERE archived_at IS NULL AND NOT paused RETURNING id;
```

On Kubernetes, run it connected to `<database>` as `<role>`, from your connection string. On Docker Compose, pass it with `-c` to `psql` in the `postgres` container, from the old Compose directory. Save the output, because it lists the IDs that you paused.